The `message` object that the Claude Messages API returns for a prompt cache pre-warm (`max_tokens: 0`) has the normal shape, with empty `content` and fully populated `usage`. This sample also shows writes split by TTL (cache lifetime) and one `iterations` entry repeating the token counts:

```json
{
  "id": "msg_01XFDUDYJgAACzvnptvVoYEL",
  "type": "message",
  "role": "assistant",
  "content": [],
  "model": "claude-opus-5-6",
  "stop_reason": "max_tokens",
  "stop_sequence": null,
  "usage": {
    "input_tokens": 8,
    "cache_creation_input_tokens": 5120,
    "cache_read_input_tokens": 0,
    "cache_creation": {
      "ephemeral_5m_input_tokens": 5120,
      "ephemeral_1h_input_tokens": 0
    },
    "iterations": [
      {
        "input_tokens": 8,
        "output_tokens": 0,
        "cache_read_input_tokens": 0,
        "cache_creation_input_tokens": 5120,
        "cache_creation": {
          "ephemeral_5m_input_tokens": 5120,
          "ephemeral_1h_input_tokens": 0
        },
        "type": "message"
      }
    ],
    "output_tokens": 0,
    "service_tier": "standard",
    "inference_geo": "global"
  }
}
```

It ends with `service_tier` and `inference_geo`.